`inputSchema` and `outputSchema`, the JSON Schemas for a Model Context Protocol (MCP) tool's arguments and result, get different treatment in the implementation guidance of SEP-2106, a proposal created on 2026-01-06 with Final status. SDKs need to update their `inputSchema` types to retain `type: "object"` while allowing any additional JSON Schema properties. For `outputSchema`, they need to remove the `type: "object"` constraint so that any valid JSON Schema is allowed. SEP-2106 records the design as accepted, and authoritative requirements are in the current MCP specification and its changelog.